When a figure on a slide comes from the workbook `./out/model.xlsx`, Claude is instructed to add a footnote giving the sheet and cell. The footnote serves a broader requirement, which is that every number in the deck must trace to the model. That requirement is one of the conventions of the `pptx-author` skill, which produces `.pptx` files for headless managed-agent sessions and is found in Anthropic's financial-services repository.